An engineering lead is deciding whether to recommend a task-memory plugin to her team and asks a colleague for a quick inventory of what it actually ships with beyond its hooks.

The Baton plugin for Claude Code includes five skills, each named with a `baton-` prefix:

- `baton-doctor` checks that Baton's hooks really run on the machine.
- `baton-inventory` maps existing work into Baton task folders.
- `baton-key` guides the user through getting and storing an OpenRouter key for Baton's review tools.
- `baton-plan` starts a large or multi-direction task with the goal set first.
- `baton-task` forms a task before any research or action on it.

Together they cover setup, checking, and starting new work. The skills come alongside Baton's four local hooks, which keep every task as a folder with a logbook.